Having learned that Claude Mythos 5.2 accepts operator notes inside the message list, a developer building a chemistry homework helper tries to tidy the code by putting the opening persona there too, as the first entry.

That position is not allowed. In a Claude API request, a `role: "system"` message cannot be `messages[0]`. The initial prompt goes in the top-level `system` field:

```json
"system": [{"type": "text", "text": "You help students with chemistry homework.", "cache_control": {"type": "ephemeral"}}],
"messages": [
  {"role": "user", "content": "How do I balance this equation?"}
]
```

The `cache_control` marker is a prompt caching breakpoint for the stable prompt. A `role: "system"` entry in `messages[]` is for instructions arriving later. It must follow a user message (or an assistant message ending in server-tool use) and be last or followed by an assistant turn. It needs no beta header, and support depends on both model and platform.